**`oauth_scope` and who can archive a federation rule**

The `oauth_scope` field of a federation rule in the Claude API determines whether an OAuth token is enough to manage that rule. With an OAuth token, a caller can manage rules whose `oauth_scope` is `workspace:developer` or `workspace:inference`, and managing includes archiving through the Archive Federation Rule endpoint. Rules with any other scope may need a Console session. The rule's `oauth_scope` is separate from the caller's own credential, which for this endpoint must be an OAuth access token with the `org:admin` scope.